**I filed a private security advisory against one of the MCP repos and I'm not sure it reached the right person. Is there anyone I can ask?**

Yes. The Model Context Protocol (MCP) Security Interest Group handles vulnerability disclosure routing. It provides a known point of contact for reporters who have filed a private security advisory against an MCP repository and need help reaching the right maintainer. The service is described for your situation, where the private advisory has already been filed. The group's initial facilitators are Den Delimarsky (GitHub @localden) and Paul Carleton (GitHub @pcarleton). For SDK issues, the group also works with the SDK maintainers on coordinated handling of SDK security advisories and on cross-SDK security defaults.